**`user_profile_id` under Linked billing with per-person profiles (Claude API, Python SDK, beta)**

The `user_profile_id` argument names the user profile for a request. In Linked billing, where a customer's Claude organization is linked to one of your profiles, the value depends on the payer when you also keep a profile per person. For a request billed to the customer, send the ID of the customer organization's linked profile. For a request that you pay for, the person's own ID can stay, as in this Python call, which omits `billing_policy`:

```python
client = anthropic.Anthropic()

message = client.messages.create(
    model="claude-opus-5-6",
    max_tokens=1024,
    messages=[{"role": "user", "content": "Hello, Claude"}],
    user_profile_id="uprof_01HV9Z",  # the person's own profile
)
```